**The `slack_grid_channel` settings level**

`slack_grid_channel` is a nested attribute that names where a setting comes from in the `anthropic_beta_claude_tag_slack_workspaces` data source of the Anthropic Terraform provider (public beta). It holds a read-only `slack` attribute with Slack's own identifiers for the channel under another workspace. In `items.sources.enabled.slack_grid_channel.slack` there are two Strings. `channel_id` starts with `C` or `G`, such as `C0456EFGH`. `workspace_id` identifies the workspace the channel is in and starts with `T`, such as `T0123ABCD`.

```
items.sources.enabled.slack_grid_channel.slack.channel_id
items.sources.enabled.slack_grid_channel.slack.workspace_id
```